**Screening user posts or policing interactions with Claude: which guidance applies**

Two different jobs can both be called moderation, and Anthropic documents them separately. One developer wants Claude to review what people post in an app and flag the harmful items. Another developer wants to moderate how people interact with Claude. The second developer should read "Mitigate jailbreaks and prompt injections." The first, whose concern is user-generated content within the application, is the intended reader of the Claude content moderation guide.